To be safe, the developer of a meal-kit planner holds every customer note in a queue until the agent finishes its work. A note such as "we're four people next week" then arrives long after it mattered.

The queue isn't needed with async tools in Claude Managed Agents (beta, header `managed-agents-2026-04-01`). A client can send a `user.message` event before the session goes idle, and the API also accepts one at `requires_action`, although it still rejects a message in a few cases. The message is not a confirmation, however. If a supplier order is waiting for approval, a customer typing "go ahead" neither allows nor denies that call, and the client still has to answer it. A message also doesn't close a call or end a script, except after some stops.